**Skill lines in `REVIEW.md`**

A skill line makes Claude Code's Code Review follow guidance kept in a skill's `SKILL.md`. It sits on a line of its own in the root `REVIEW.md` and has the form `@.claude/skills/<folder>/SKILL.md`. The path is written from the repository root, with the skill's folder directly under `skills/`. Code Review includes the skill file only when it reads `REVIEW.md` from a protected branch.

```markdown
# Review instructions

Report at most five Nits per review.

@.claude/skills/api-review/SKILL.md

Treat any change under `migrations/` as Important.
```